**How widely can I share a Claude Tag write key?**

Keep it to a small group. An Enterprise Admin API key with the `write:claude_tag` scope can add a plugin to a Claude Tag Bundle, and it needs no other scope to do it. A Bundle supplies Claude's tools in the Slack channels and workspaces it's attached to, and the hooks and MCP servers of an added plugin run in the sessions that use that Bundle. Whoever holds the key can therefore add code to Claude's sessions.

A person or script that only reads a Bundle's plugin list uses the separate `read:claude_tag` scope. The Claude Tag API is in beta and available to Claude Enterprise organizations only.